A request that is still served after its history was edited may have lost reasoning, and a request that is refused has failed outright. Either event deserves a log line. Claude API models with preserved thinking, Opus 5.5+ for one, produce these outcomes when a thinking block is replayed after a changed prefix, according to whether `prefix_mismatch_behavior` is `"drop_block"` or `"error"`. With either value in place, capture the evidence that the API returns: the 400 errors or the `input_transformations` entries.